A 10,000-token manual budget on Claude Opus 4.6 looks like this in the Anthropic Python SDK (extended thinking, deprecated on Claude 4.6 models):

```python
client = anthropic.Anthropic()

client.messages.create(
    model="claude-opus-4-6",
    max_tokens=16000,
    thinking={"type": "enabled", "budget_tokens": 10000},
    messages=[{"role": "user", "content": "..."}],
)
```

To hand the sizing of reasoning to the model, change `model` to `"claude-opus-5-6"`, swap the thinking argument for `thinking={"type": "adaptive"}`, and add `output_config={"effort": "high"}`. Leave `max_tokens` at 16000. The `high` level is illustrative and was not derived from the budget. The rewritten call uses adaptive thinking.